**No main file, yet the server still has a policy**

Mei, a platform engineer at a game studio running Claude Desktop on third-party (3P), has to add a key to Claude Code's administrator policy on a Linux SSH host. She lists `/etc/claude-code/`, sees no `managed-settings.json`, and is ready to treat the host as blank. Then she notices a folder named `managed-settings.d` with files a colleague left inside.

Those files count as Claude Code managed settings, the administrator policy for Claude Code. Files in a `managed-settings.d` folder in the same directory as `managed-settings.json` are part of the policy on macOS, Windows, Linux and WSL.

The host therefore had managed settings before Mei's change. She adds her key to them and leaves `parentSettingsBehavior` as it is, set or unset, because changing it changes how the Claude Code and Claude Desktop policies combine.